The interview-prep skill, which belongs to the human-resources plugin in anthropics/knowledge-work-plugins, lists four trigger phrases in its description: "interview plan for", "interview questions for", "how should we interview" and "scorecard for". It is also meant to apply when the user is preparing to interview candidates. Once triggered, the skill has Claude create a structured interview plan.